Go's beta tool runner for the Claude API, `BetaToolRunner` in the SDK's `toolrunner` package, always runs the tools that Claude requests and appends both the assistant message and the tool results. Code that loops around the runner therefore cannot deny a call. For a tool with side effects, approval is enforced in the handler, the function that implements the tool, and the check precedes the work:

```go
if !approved(input.To) {
    return anthropic.BetaToolResultBlockParamContentUnion{}, fmt.Errorf("denied by the user: %s", input.To)
}
```

Here `approved` is the application's own function. Handlers for one turn run concurrently, so it has to be safe to call in parallel.